**At what point can my code read the new store's ID?**

*Writing a Go service that logs the ID as early as possible. My plan was to grab it the moment the status flips to `running`.*

That moment can be slightly too early. A dream in Claude Managed Agents (research preview, Claude API) writes to an output memory store separate from its input, and the workflow first clones the input store. Once the clone is done, shortly after the dream starts `running`, the output store ID shows up in the dream's `outputs` array. In Go and C# the field is spelled `Outputs`. A `running` dream can therefore briefly report an empty array, so check that `Outputs` has an entry before reading from it, and poll again if it doesn't.